**Can the compliance feed tell me the Purview classification of files people upload to Claude projects? I'd like to treat it as the official record.**

It reports labels, but they aren't proof of classification. In the Compliance API activity feed (`GET /v1/compliance/activities`), the `claude_project_document_uploaded` activity has an optional field, `purview_sensitivity_labels`. It gives the Microsoft Purview sensitivity labels of the file that the document's text was extracted from, and it takes one of the forms `Found`, `NotApplicable`, `Unreadable` or `NotChecked`, or is null.

Two cautions apply. The values come from unsigned text inside the file, so they work as a signal to alert on and don't establish how the file is classified. They are also not encrypted with your organization's customer-managed key, if it has one.